Plants in one company can differ in a few settings and agree on the rest, and the Claude for Manufacturing config profile records only the differences. Anything written in the top-level block counts as shared. A plant's own timezone, shift pattern, production day start, vocabulary or capability is written as an override that applies to that plant alone, and everything left unstated is inherited. In the profile's example, Brantford runs two 12s while Fairview runs three 8s. Each set of overrides lives in a `### Site:` block.